Calling Claude from Swift with the interface already used for Apple's on-device model became possible on June 9, 2026, across iOS 27, macOS 27, visionOS 27, and watchOS 27 (beta). That shared interface was `LanguageModelSession`, and Claude itself ran on a server instead of on the device. What made the connection was Anthropic's Swift package, released in beta, which added Claude to Apple's Foundation Models framework as a server-side `LanguageModel`.